**Quick one: when removing a Claude Enterprise MCP tunnel install, which directory, values file and name do the commands assume?**

That depends on how the install (one cluster's or host's copy of the tunnel stack) was deployed. Helm commands assume `values.yaml` and the name `mcp-tunnel`. Docker Compose commands assume that you run them in that install's deployment directory. Both defaults hold unless an individual step says otherwise.

An install that was given a different install name changes the rule. Put that name wherever `mcp-tunnel` appears, in every step and every command for that install. The substitution also applies to procedures that the removal steps link out to on other documentation pages, such as printing the CA fingerprint.